Say a client library's configuration includes `top_p`, and its outgoing request to Claude Haiku 4.5 also shows `temperature`. Both get removed, along with `top_k` if it appears, when the application needs Anthropic's text watermark on the generated text. Checking the library's settings as well as the request body it sends is how such values are found. Requests to Claude Sonnet 4.5, Claude Sonnet 4.6, Claude Opus 4.5, Claude Opus 4.6, and Claude Opus 3 (model access on request) are handled the same way when the watermark is needed.